**Q: My understanding is that you can click a number in the S&P Global earnings preview and see where it came from. True?**

True. The earnings-preview-beta template, in the S&P Global plugin of anthropics/financial-services, wraps figures in links that jump to numbered entries in the report's appendix:

```html
<a href="#ref-N" class="data-ref">$[XX.X]B</a>
```

The appendix itself tells readers: "Every claim in this report is hyperlinked to its entry below." Its table has four columns, named Ref, Fact, Value and Source & Derivation. Rows are grouped under headings such as Quarterly Financials and Valuation, and each entry's row carries an id like `ref-1` that the link targets.